Priya runs a support-ticket triage agent on the Claude API, and her finance lead wants the monthly bill cut. She plans to trim prompts and move to a cheaper model, then skim a few replies to see whether they still look fine.

Skimming will not tell her whether she saved money or broke the product. The Claude Cookbook guide "Cost Optimization on the Claude API" (published August 9, 2026) says that optimizing cost on your own workloads requires a robust eval suite to avoid severe quality regressions. An eval is a set of test cases with expected outcomes, scored as a pass rate.

Priya should build that suite first, measure a baseline on a capable model, and fix the pass rate she needs. Cost then becomes the number to minimize under that constraint. Before a production decision, she should aim for around fifty cases and at least five trials per configuration.